# Troubleshooting: contributing to an MCP SDK or tool

These entries cover obstacles that contributors meet when working on Model Context Protocol (MCP) SDKs and tools.

**I can't find the SDK's code in the specification repository.**
It isn't there. The repository at github.com/modelcontextprotocol/modelcontextprotocol contains the specification, the docs and the Specification Enhancement Proposals (SEPs). Look in the `modelcontextprotocol` GitHub organization, where each SDK and tool has a repository to itself.

**My pull request was closed.**
Check whether it had an assigned issue. Rules are set per repository, and some repositories close pull requests that lack one. Read that repository's contributing guide and, if it requires assignment, ask to be assigned to the issue.

**The repository has no contributing guide.**
Ask in its channel. For the MCP Python SDK, that channel is `#python-sdk-dev`.

**I wrote a patch for Inspector or for a reference server.**
Both accept issues only. Describe the problem in an issue, because pull requests are not a route into these repositories.

**I want to help but have nothing to work on.**
Search for issues labeled `good first issue` or `help wanted`. Opening a new issue is also an option.

**I'm planning something sizable and don't know when to start coding.**
Anything larger than a small bug fix calls for agreement on the approach, reached in the issue, before code is written.

**I don't know how soon my issue will be triaged.**
Triage times for issues depend on the SDK's tier. The SDK list shows the tier of each MCP SDK, so look up the one whose repository you filed in.